`records.json`, the output of the clinical-note-extract skill in Anthropic's experimental Claude for Healthcare plugin, carries whatever PHI (protected health information) was in the source notes. The skill's README therefore says to treat the run directory under `~/.claude/data/healthcare/clinical-note-extract/` as local working state. It should not be copied to shared storage without explicit instruction, and it should be deleted when the run is done.